**Q: Building a back-and-forth chat with the Claude Agent SDK, all in one running process. Must I store some conversation ID and pass it on every turn?**

You can skip ID handling altogether. Both Agent SDK languages can track the session (the accumulated conversation history) across calls for you, and the mechanism depends on the language:

- **Python:** use `ClaudeSDKClient`. Send every turn through the same client instance and each query continues the same session.
- **TypeScript:** pass `continue: true` in the options of each follow-up `query()` call.

These are the recommended choices for multi-turn conversations inside a single process. Tracking an ID yourself is needed for other cases, such as returning to a specific past session that isn't the most recent one, where you pass the ID to `resume`.